`updated_at.gte` suits repeated polling of the Compliance API local session list, `GET /v1/compliance/apps/sessions/local`, which covers Claude Enterprise sessions on users' machines. It returns sessions whose last inference call (a Claude API call made by the client) is at or after the supplied time. It can sit beside `created_at` filters and alters neither ordering nor pagination. A poll may lag slightly: new sessions and messages show up after a short processing delay, typically within minutes, so absence right after a session starts does not prove it was uncaptured.